**Q: What does a Canva export request look like in Anthropic's canva-creator skill, and where does the image link come from?**

The Canva Connect API reference in the small-business plugin's canva-creator skill shows this request, which passes the design's ID and a `format` object:

```
POST /exports
{
  "design_id": "<design_id>",
  "format": {
    "type": "png",
    "export_quality": "regular",
    "pages": [1]
  }
}
```

Export runs as a job, so the link arrives later. You poll `GET /exports/{job_id}` until `status == "success"`. The finished response includes a list of links, `urls[]`, and the first one, `urls[0]`, is used both as the preview link and as the HubSpot attachment URL. The reference describes the export output as a permanent URL.